Structured outputs makes Claude's response follow a JSON schema supplied with the request, and seven Claude Opus models support it on Claude Platform. They are `claude-opus-5-6`, `claude-opus-5-5`, `claude-opus-5`, `claude-opus-4-8`, `claude-opus-4-7`, `claude-opus-4-6` and `claude-opus-4-5-20251101`. The last of these IDs carries a date suffix, while the other six do not.